To get complete spreadsheet dumps out of Cowork transcripts, a developer at a farming cooperative sets the size limit for tool output to 50,000,000. No error appears, yet the largest results still end early.

On the Compliance API local session messages endpoint (Claude Enterprise, scope `read:compliance_user_data`), two parameters bound tool blocks: `tool_use_input_max_bytes` for what was passed to a tool and `tool_result_max_bytes` for what came back. Each starts at 10,000 bytes. The server returns at most about 1 MiB per string and clamps any larger request down to that ceiling, which is what happened here. Passing `-1` asks for the maximum directly. Passing `0` is rejected with 400 Bad Request.

```bash
curl --fail-with-body -sS -G \
  "https://api.anthropic.com/v1/compliance/apps/sessions/local/clls_01HxKpLmNoPqRsTuVwXyZaBc/messages" \
  -H "x-api-key: $ANTHROPIC_COMPLIANCE_ACCESS_KEY" \
  -H "anthropic-version: 2026-10-21" \
  --data-urlencode "tool_use_input_max_bytes=-1" \
  --data-urlencode "tool_result_max_bytes=-1"
```